Two services at a warehouse-robotics firm read the same trace-export settings from Claude, yet the JSON they get back has different field names. One makes raw HTTP calls written during the beta. The other just had its Anthropic SDK upgraded.

The difference is this header on telemetry destination requests, which manage the OpenTelemetry endpoints that receive Claude API spans:

```
anthropic-beta: telemetry-destinations-2026-08-11
```

Requests that send it keep working, including those from SDK and CLI versions released during the beta, and their responses keep the beta's field names. In upgraded SDK and CLI versions, the methods under `beta` remain but send no header, so they return only the new names, such as `delivery_health.traces.last_error`.

To align both services, remove the header from the HTTP calls, move SDK calls out of `beta` (in Python, to `client.organization.telemetry_destinations`), and read the new names.